**Q: Policy team says the RCP exception for Anthropic is in. How do I confirm?**

Run **Test setup** in the Claude Console when you connect the bucket. For customer-owned storage on Amazon S3 in Enterprise Frontier Safeguards (EFS, in beta), that test is the check for the resource control policy (RCP) change. While a policy still blocks Anthropic's account `804820989669`, the test fails at the IAM roles and you see several failed checks.

If that happens, go back to the team that manages your AWS organization's policies. The change often belongs to them and not to whoever sets up the bucket, which is why it makes sense to file the request early in the setup.